**Two identity filters merged into one**

People and service accounts each had a separate filter and a separate grouping in Claude's legacy Usage and Cost API: `account_ids[]` with `group_by[]=account_id`, and `service_account_ids[]` with `group_by[]=service_account_id`. The beta Usage and Cost Analytics API treats both as actors. A saved list of tagged IDs needs no conversion and goes straight into `actor_ids[]`. To split results, group by `actor` or `actor_type`, then take the ID from `actor.user_id` or `actor.service_account_id`, depending on which kind of identity the row describes.